Covering both brand identity and product UI patterns is the goal when an organization prepares the design system that Claude Design draws on for every project. The recommended way to reach that coverage is to pull in people from brand design and from product design, rather than from only one of the two groups, when choosing who does the setup.